**Q: Queued three messages in Claude Code while it was busy. Can I make it stop and read them now?**

Yes, with the send-now key that Claude Code 2.1.275 added. Press ctrl+enter, or use the sequence ctrl+x ctrl+s. Either one interrupts the current turn and sends all of your queued messages at once, so all three go together.

The display also tells you where those messages stand. Sent and queued messages show in gray until the model receives them, so a gray message is one that has not reached the model yet.